**Identity providers that issue certificates instead of client secrets**

Some identity providers hand out certificate credentials in place of client secrets. For that case, the Claude Code 2.1.284 release gave the Claude apps gateway a way to authenticate as a client with a certificate when it talks to its identity provider. This form of certificate client authentication is identified in the changelog as `private_key_jwt`.